**Threshold versus on-demand compaction: who waits?**

*Q:* Designing a tutoring app with hours-long sessions on the Claude API. Can I get compaction's summary of older turns written without a student sitting through it?

*A:* That depends on how compaction is triggered. With a token threshold, the request that crosses it writes the summary first, so that turn waits. Where an on-demand form of compaction is offered, you send a separate request in the background while the context still has room. That request returns the summary, and no turn waits for it. Confirm the on-demand form is available to you before designing around it. Either form changes what the model sees, so check recall on your eval.